Model-specific prompting guides from Anthropic exist for eleven Claude models: Claude Fable 5.2, Fable 5.1, Fable 5, Sonnet 5.6, Sonnet 5.5, Sonnet 5, Opus 5.6, Opus 5.5, Opus 5, Opus 4.8 and Haiku 5.5. Each guide describes where that model behaves differently and what to change in a prompt. The three Fable guides also serve Claude Mythos 5.2, Mythos 5.1 and Mythos 5, matched by version number. Read your model's guide first, then the general prompting techniques.